**Our agent asks a manager to approve a payment through a tool that can take ten minutes. If I make that approval async, is it safe to rely on Claude holding off on the payment tool?**

Don't rely on it. Making a call async on the Claude API means answering it at once with a running result, and Claude keeps working while the call runs. On models that support async tools, Claude can call a risky tool, such as a payment or a deploy, before the approval or check has passed.

The gate has to live in your own code. When the payment call arrives, your application should confirm for itself that the approval came through before it moves any money. A deploy that depends on a pending check needs the same treatment.